**Q: We're about to roll out Claude Desktop on 3P 20.12914.0. Some of our SSH servers already have people's AWS and gcloud logins on them. Will those be ignored until someone sets them up for Claude?**

They won't be ignored. After an update to Claude Desktop on third-party (3P) 20.12914.0 or later, where the configured credential kind uses a sign-in on a Linux or macOS host, new SSH remote sessions use the AWS or Google credentials already on that host as they are.

Administrators can prevent this in two ways. Keep the host off `sshHostAllowlist`, the managed setting that decides which hosts users can connect to, or have a launcher start Claude Code on that host.